**How to enable covered models in a ZDR workspace on Claude Platform**

These steps are for organizations that use zero data retention (ZDR) workspaces and want access to covered models, which are Mythos-class models and future models of similar capability that Anthropic designates. Covered models require 30-day retention of prompts and outputs under a policy effective June 9, 2026.

1. **Choose the workspaces.** For the Claude API used directly from Anthropic through Claude Platform, retention is set per workspace. List only the workspaces where covered models will be called.
2. **Turn on retention.** In the developer console, open Workspace > Manage > Privacy Controls for each chosen workspace and enable retention. The ZDR-enabled workspaces you leave alone keep ZDR.
3. **Repeat at the workspace level on Claude Platform on AWS, if you use it.** Retention there works the same way as on the direct Claude API, and Anthropic handles the retained data under the same controls.
4. **Check Claude Code.** When Claude Code runs through the Anthropic API, the workspace it operates in governs its data handling. It can use covered models if that workspace has retention enabled. For developers who sign in directly, enable retention on the organization's Claude Code workspace.
5. **Consider the optional additions.** Eligible organizations can add customer-managed encryption keys and access transparency audit logs. A technical white paper in the Anthropic Trust Center describes the threat model for retained data and the associated privacy controls.

These steps do not cover Amazon Bedrock, Google Cloud's Agent Platform, or Claude in Azure Foundry, where retention is configured on the cloud provider's side.